Oluwaseun builds an interactive fiction game in C# and reaches Claude through Vertex AI. He wants to try two models that his old SDK release predates, and he is also tired of his hand-written logic that notices when a request is declined and sends it again some other way.

Both needs point to version 0.5.0 of the Anthropic C# SDK's Anthropic.Vertex package. Released on 2026-06-09, it added support for the models `claude-mythos-5` and `claude-fable-5`, with support for server-side fallbacks on refusal, where the fallback after a declined request is handled on the server. The same release added client-side fallbacks middleware for API providers that do not support server-side fallbacks. If the game is still on 0.4.0 or earlier, Oluwaseun should update Anthropic.Vertex before pointing it at `claude-mythos-5` or `claude-fable-5`.